**Decision guide: Does the Azure plugin match your task?**

The Claude plugin marketplace on claude.com carries a plugin named Azure. The checks below compare a piece of work against what the plugin's listing claims.

**Check 1: Is the work done on Azure?** The plugin is built around that platform. Its listing says the plugin's reach covers 50+ Azure services, and both pieces that it integrates are specific to Azure: the Azure MCP server and specialized Azure skills.

**Check 2: Do you need tasks performed or only general guidance?** The listing describes the plugin as turning Claude into an Azure expert and says the integration exists to move beyond generic advice. It presents the result as Claude carrying out "real-world tasks."

**Check 3: Does the job fall under one of the named tasks?**

| What you want to do | Task named in the listing |
|---|---|
| See which resources exist | Listing resources |
| Check a deployment | Validating deployments |
| Find the cause of an infrastructure problem | Diagnosing infrastructure issues |
| Improve what you spend | Optimizing costs |

A job that passes all three checks is within the scope that the Azure plugin's listing describes. The listing does not enumerate the 50+ services, so its description alone does not confirm whether one particular Azure service is among them.